A flashcard app for language learners generates example sentences with an agent on Claude Managed Agents (beta). Its developer has set aside a day to adopt a newly released Claude model, expecting to adjust token limits, reasoning parameters and history handling.

None of those three needs attention. Managed Agents manages `max_tokens`, `thinking` and the conversation history, so they don't change for a new model. The switch itself is an update to `model` (C#, Go: `Model`) on the agent definition. In Python, where `agent` is the retrieved agent:

```python
updated_agent = client.beta.agents.update(
    agent.id,
    version=agent.version,
    model={"id": "claude-opus-5-6", "effort": "medium"},
)
```

The change takes effect on the next session created, except in certain cases that keep the old model. The update replaces the whole `model` value, so include every setting to keep. The spare hours can go to checking access, reviewing prompts and testing on a copy of the agent.